To learn how much each person's Claude Code use costs, filter a cost report to the Claude Code product and group it by actor:

```text
products[]=claude_code&group_by[]=actor
```

Swapping the grouping to `api_key_id` attributes cost to API keys. These parameters go to the cost endpoint of the Usage and Cost Analytics API, which is in beta. A team that also wants productivity metrics next to per-user estimated costs can get both from the Claude Code Analytics API.